Hiro builds a timeline view for a design agency's Zoom reviews and wants to mark the stretches when somebody was presenting from their screen.

A pair of Zoom WebSocket events bounds each stretch: `meeting.sharing_started` is triggered when screen sharing begins, and `meeting.sharing_ended` when it ends. The WebSockets event reference in the partner-built Zoom plugin (Anthropic's knowledge-work-plugins repository) gives a sample for each. In both, `payload.object` includes a `participant` object with `id` and `user_name`. Only the `meeting.sharing_started` sample adds `sharing_details`:

```json
"participant": {
  "id": "participant123",
  "user_name": "John Doe"
},
"sharing_details": {
  "content": "screen",
  "date_time": "2024-01-25T10:15:00Z"
}
```

Hiro reads the start of a stretch from `sharing_details.date_time`. The `meeting.sharing_ended` sample has no such block, so for the end he can turn to `event_ts`, the millisecond Unix timestamp in the structure that the reference says all events follow.